Halfway through preparing to let clients hold their own Claude safety data, an engineer at a benefits-enrollment vendor considers telling Anthropic that the company's existing organization handles no protected health information (PHI). The company has a Business Associate Agreement (BAA) with Anthropic and also Legacy Zero Data Retention (ZDR).

With that pair of arrangements, he shouldn't make the confirmation. A company that has both a BAA and Legacy ZDR uses Enterprise Frontier Safeguards (EFS) in a new organization rather than the current one. It must not confirm that the current organization is free of PHI, and that holds for both channels: the Verification Portal and the Anthropic account team. EFS stores a customer's safety data in a bucket that the vendor or customer holds; offering it is in beta and needs Anthropic's approval.